# Worked example: clearing `ENOTEMPTY` while updating Claude Code on Linux

Priya installed Claude Code globally with npm and manages Node with nvm. She runs `npm install -g @anthropic-ai/claude-code@latest` over the existing install, and npm fails while moving the old package directory aside:

```text
npm error code ENOTEMPTY
npm error syscall rename
npm error path /home/you/.nvm/versions/node/v22.13.1/lib/node_modules/@anthropic-ai/claude-code
```

The `npm error path` line identifies the directory npm couldn't move. It has to be deleted, along with any `.claude-code-*` directories beside it that interrupted runs left behind.

She first compares that path with the output of `npm root -g`. Had she switched Node versions with nvm, the two might differ, and she would delete the directories named in the error. Here the path sits under the global root, so the standard macOS and Linux commands apply:

```bash
rm -rf "$(npm root -g)/@anthropic-ai/claude-code"
rm -rf "$(npm root -g)/@anthropic-ai/.claude-code-"*
```

Zsh answers the second command with `no matches found`, which only means there were no leftovers.

Her `npm --version` shows 12.0.x. npm 12 skips Claude Code's postinstall step by default, so she reinstalls with the npm 12 fix. She updates npm to 12.1 or later first, since on 12.0.x the `allow-scripts` setting can cause `EALLOWSCRIPTS` in project installs that an `npx` tool or `npm run` script starts. She then reads the existing list, because setting it replaces the whole value:

```bash
npm install -g npm@latest
npm config get allow-scripts
```

It lists no packages. Any that appeared would go inside the quotes, as in `"allow-scripts=@anthropic-ai/claude-code,<package>"`.

```bash
npm config set "allow-scripts=@anthropic-ai/claude-code" --location=user
npm install -g @anthropic-ai/claude-code@latest
```

Finally, `claude --version` prints a version such as `2.1.211 (Claude Code)`.